Sofia looks after the build servers at a university lab. A researcher asks her to bump the Claude client library from 1.45.0 to 1.50.0, but the CI image still runs Go 1.23, and she wants to know whether the toolchain must change first.

It must. The Anthropic Go SDK (anthropic-sdk-go) began requiring Go 1.24 in version 1.47.0, released on 2026-06-05. The jump from 1.45.0 to 1.50.0 crosses that release, so Go 1.23 no longer meets the requirement.

Sofia has two options. She can update the CI image and developer machines to Go 1.24 and then upgrade the SDK, or she can stop at 1.46.0 (2026-05-28), the last release before the requirement was introduced, until the toolchain update is scheduled.